The `/status` command in Claude Code v2.1.331 or later can show a **Telemetry** row that lists the host of the session's OpenTelemetry collector. The row appears only in terminal sessions that get their collector from the Enterprise Admin Console. If its text starts with `not sent to`, that session isn't exporting telemetry.

```text
/status
```